Staging for a car-wash membership bot uses automatic credentials, while production uses hand-made ones. The developer asks why staging works without a domain in its configuration and whether production can skip it too.

It cannot. In the Anthropic Helm chart for MCP tunnels on Claude Platform (research preview), the proxy learns its tunnel domain in one of two ways. With `setup.enabled` true, as in staging, the chart takes the domain from the Secret and injects it as a `-tunnel-domain` flag. With `setup.enabled: false`, as in production, the domain is required in `values.yaml`:

```yaml
setup:
  enabled: false

gateway:
  config:
    tunnel_domain: YOUR_TUNNEL_DOMAIN_HERE
```

The value to paste is the domain on the production tunnel's detail page in the Claude Console, the same one used as `TUNNEL_DOMAIN` when generating the server certificate.